An artifact in Claude Code is a live, interactive web page. According to Anthropic's beta announcement of June 18, 2026, Claude Code builds the page from the full context of the session. The page is live in the sense that it updates as the session works, so a dashboard or release checklist made this way changes while the work continues.